**Two counters for cache-creation tokens**

Input tokens used to create cache entries appear as two separate counters in Anthropic's sample per-user usage row: `ephemeral_5m_input_tokens` and `ephemeral_1h_input_tokens`. Tokens read from the cache are counted elsewhere, in `cache_read_input_tokens`. Both creation counters are nested inside the object named `cache_creation`, part of each row returned by `/v1/organizations/analytics/user_usage_report`. That path is the Claude API's legacy Get Per-User Token Usage endpoint, offered to Claude Enterprise organizations using a key with the `read:analytics` scope.